**The `channels:join` permission in Claude Tag**

`channels:join` is the Slack permission that the Claude app uses to enter a channel itself in Claude Tag. It comes into play when a member selects **Add to channel** or **Approve and post** in a direct message with Claude, and when a public channel's name matches an admin's auto-join pattern. Because Claude performs the join under its own permission, Slack's audit log attributes the event to the Claude app and lists no inviter. The member's button selection never appears in Slack's log. An entry like this does not indicate a misconfiguration.